**Why the TypeScript SDK for the Claude API is off in web browsers**

Running Claude API client code in a web browser risks exposing secret API credentials. To avoid that, the Anthropic SDK for TypeScript (`@anthropic-ai/sdk`), which is aimed at server-side applications, disables browser use by default. A developer who still wants the SDK to run in a browser has to opt in deliberately, and the way to do so is to set `dangerouslyAllowBrowser` to `true`.